**Is Claude Sonnet 5 going away? I saw it marked "legacy" and got nervous.**

You can keep using it for now. Claude Sonnet 5, whose model ID is `claude-sonnet-5`, came out on June 30, 2026, and its lifecycle status is Active (legacy). The model remains available and continues to serve requests, but it is no longer the current Sonnet model; Claude Sonnet 5.6 holds that position. On timing, the retirement of Claude Sonnet 5 is set for no sooner than June 30, 2027, one year after its release. Read that date as the earliest point at which retirement could happen, not as a fixed shutdown day.